Back from a leave that ran from April to mid-July 2024, the developer of a pet-adoption site resumed work on prompts that turn shelter notes into animal profiles. Her old routine was manual: draft a prompt, invent sample notes, and eyeball the results. A colleague mentioned that the Developer Console had changed while she was away.

Its prompt tooling had grown in two steps. On May 10, 2024 came the prompt generator, which helped developers guide Claude to generate high-quality prompts tailored to specific tasks. On July 9, 2024 came two more tools: automatic test case generation using Claude, and an output comparison mode that showed outputs from different prompts side by side.

She could now draft with the prompt generator, have Claude generate test cases, and compare competing profile prompts, all in the Developer Console.